**Why does the synopsis from Anthropic's clinical-trial-protocol skill have two rows about duration? They look redundant to me as a newcomer.**

They measure different things: one covers the study as a whole, and the other covers a participant's time in it. In the skill from the anthropics/healthcare repository, the Study Duration row lists the enrollment period, the treatment/intervention period, the follow-up period and the total study duration, all in months.

The Participant Duration row starts with the screening period, written as "Up to X days". It then gives the treatment period and the follow-up period, each in weeks or months, and ends with the total participation duration in months. Enrollment appears only in the study row, and screening appears only in the participant row.